**Telling a lighter web search from a full one in Claude Code**

A PreToolUse hook that needs to know how thorough a Claude Code web search will be has three cases to handle. A lighter search is marked `"standard"`. A full search is marked `"extended"`. An unmarked call also gets the full search, which matters because certain sessions omit the value. On Claude Code v2.1.282 or later, the marker is the optional `mode` field in the `WebSearch` tool's `tool_input`. This call asks for the lighter search:

```json
"tool_input": {
  "query": "react hooks best practices",
  "mode": "standard"
}
```